When a user specifically requests legal research or Westlaw Deep Research, or asks for CoCounsel Legal support, the CoCounsel Legal plugin for Claude has a skill meant for those cases. The skill's own description directs Claude to use it whenever such a request comes up. On the plugin's page in the Claude marketplace, it appears under "What's included" with the name `cocounsel-legal:deep-research`.